Seven tools whose names begin with `list_` let Claude retrieve data from the Salesflare customer relationship management (CRM) system: `list_accounts`, `list_contacts`, `list_opportunities`, `list_pipelines`, `list_tags`, `list_tasks` and `list_users`. Alongside them sits an eighth retrieval tool, `get_account_feed`. They are provided by the Salesflare connector for Claude, found in the Claude marketplace, which reads data according to the permissions of the connected Salesflare user.